**Q: If I have `visitor_management:write` in Zoom, I can send visitor invitations too, right?**

Sending is listed under a different scope. The classic OAuth scopes reference in the Zoom plugin for Claude (anthropics/knowledge-work-plugins) associates `visitor_management:write` with three APIs: Update an invitation, Delete an Invitation and Check in a visitor. Among the Visitor Management scopes, Send an invitation appears only under `visitor_management:write:admin`, and it is the sole API in that scope's list.

The mix-up is understandable, because both scopes carry the identical description, "Update visitor management information". Their API lists do not overlap, so the admin scope is not listed as a superset of the plain write scope.